An open-source note-taking plugin lets people connect their own Claude API access. Its README ends with a line sending users to the "Anthropic Help Center" at support.anthropic.com for questions that the plugin's author cannot answer. A user opens an issue asking whether that is still the right name, since everything else they find says Claude.

The user is right to ask. On September 16, 2025, the Anthropic Help Center at support.anthropic.com was renamed the Claude Help Center, with support.claude.com as its address. The rename was part of bringing Anthropic's developer offerings together under the Claude brand. The fix is one line of the README: call it the Claude Help Center and link to support.claude.com. The plugin's code needs no matching edit, because that same consolidation left API endpoints, headers, environment variables and SDKs unchanged.